**What JSON comes out of an annotated Java tool class? I'd expected a loose schema that tolerates extra keys.**

The generated definition is strict. For its beta tool runner, the Anthropic Java SDK marks the tool with `strict: true` (strict tool use). Take an input class `CalculateSum`, described as "Add two numbers together", with public `double` fields `a` and `b` described as "First number" and "Second number". The SDK produces:

```json
{
  "name": "calculate_sum",
  "description": "Add two numbers together",
  "input_schema": {
    "type": "object",
    "properties": {
      "a": { "description": "First number", "type": "number" },
      "b": { "description": "Second number", "type": "number" }
    },
    "required": ["a", "b"],
    "additionalProperties": false
  },
  "strict": true
}
```

Both `double` fields map to JSON type `number`, both appear in `required`, and `additionalProperties` is `false`.